A graduate student wants to process a very long government report while chatting with Claude, and she worries that hundreds of pages of converted text will flood the conversation and crowd out her own questions.

Unstructured Transform, a plugin in the Claude marketplace, keeps converted content on a separate path. Work is submitted as an asynchronous job, and the results are delivered out of band, meaning outside the conversation, through a download link. According to the plugin's listing, this design means that even large documents never overwhelm the conversation. One condition matters for her planning: the download link is short-lived, so she should fetch the converted report soon after receiving it. The plugin's tools include `check_job_status` and `get_job_results`.